Writing an onboarding guide for new hires at a design agency, Pilar wanted an exact inventory of what Claude could call once it was linked to the agency's Railway hosting. A vague summary would not do, because she needed the names.

The Railway connector in the Claude marketplace, which lets Claude work with Railway workspaces directly, provides 16 tools:

```
accept-deploy
create-deployment
create-project
delete-feature-flag
deploy-artifact
get-feature-flag
get-logs
get-status
list-deployments
list-feature-flags
list-projects
list-services
railway-agent
redeploy
set-feature-flag
whoami
```

Pilar can copy that list into her guide as it stands. Four names begin with `list-`, three begin with `get-`, and two begin with `create-`. One entry deserves its own note in the guide: `railway-agent` is a conversational bridge to Railway's own infrastructure agent, included for complex, multi-step operations.